# Troubleshooting: reading the Claude Code plugin install summary

After you choose a scope for a plugin in a Claude Code terminal session, Claude Code installs it and prints a summary. The end of that summary says whether the plugin is usable in the current session. Match the message you see to an entry below.

**`Plugin is now active.`**
The plugin is ready to use in this session.

**`Plugin is now active.` followed by a note beginning `Its bundled MCP server needs`**
The plugin is active, but the MCP server that ships inside it can't start because its options aren't set yet. Run `/plugin`, go to the **Installed** tab, select the plugin, and choose **Configure**.

**`Run /reload-plugins to apply.`**
The session needs a reload to pick up the plugin. The panel closes and Claude Code runs that reload for you, so typing the command is usually unnecessary. There is one exception: when the reload would invalidate the prompt cache, Claude Code shows a warning and leaves the plugin pending. To activate it regardless, run:

```text
/reload-plugins --force
```

Forcing the reload costs one uncached request.

**A summary containing `The plugin couldn't` or `Part of the plugin didn't load`**
The plugin had a load error. Open `/plugin` and switch to the **Errors** tab, which gives the reason.

The three problem cases lead to three different places. An unconfigured bundled server is fixed from the **Installed** tab, a pending plugin is activated with the forced reload, and a load error is explained on the **Errors** tab.